The main trade-off of client-generated task IDs in the Model Context Protocol (MCP) proposal SEP-1686 (created 2025-10-20) falls on servers. A server that wraps an existing workflow system with its own identifiers generally keeps a mapping from the client's IDs to the system's IDs. An MCP server wrapping AWS Step Functions, for example, might receive the task ID `"client-abc-123"` and need to track that it corresponds to the execution ARN `"arn:aws:states:...:exec-xyz"`. SEP-1686 is a historical record of the experimental tasks feature shipped in the `2025-11-25` specification.